**The automatic copy ran on an old Claude Desktop build, before 5.11492.0. My pins and session groups were missing. What does an update bring back?**

For Claude Desktop on third-party (3P), where the automatic copy from an earlier third-party configuration ran before 5.11492.0, the first start on version 5.1231.0 or later fills some gaps. It brings the sidebar pins of your projects and the custom groups of your sessions.

More arrives at that point if the automatic copy is still turned on. You get the earlier versions of your live artifacts. If you had no earlier sessions, you also get your projects, scheduled tasks, and instructions. The update doesn't change items that had already arrived.